Every Monday, a warehouse logistics supervisor builds the same status summary from the previous week's shipment files. He keeps a calendar reminder for it and a saved block of text that he pastes to Claude each time. When Monday gets busy, he dismisses the reminder and the summary slips to Wednesday.

Claude Cowork has a feature for this: scheduled tasks, which run recurring work. Cowork is Claude working directly with a person's files, folders, and apps, reading them, editing them, and producing real outputs. The supervisor can set up the weekly summary as a scheduled task in Cowork, replacing both the reminder and the pasted request. He should still review each summary, since reviewing outputs is part of working safely in Cowork. The Claude Academy course "Introduction to Claude Cowork" teaches how to run recurring work this way.